# How to tune clones on a Claude Code self-hosted runner

In a Claude Code self-hosted environment (public beta on Team and Enterprise plans), the runner is the process that executes cloud sessions on your hosts. Three settings, read from the runner's environment only, control how source code arrives.

## 1. Choose how much history to fetch

Fresh clones use a git fetch depth of `50` unless you change `CLAUDE_RUNNER_FETCH_DEPTH`. Give it any positive integer, or use `full` or `0` for a complete fetch.

```bash
export CLAUDE_RUNNER_FETCH_DEPTH=full
```

## 2. Give a large repository time to start sending

A git server may spend a while preparing the pack for a big repository before any data flows. `CLAUDE_RUNNER_FETCH_SERVER_PROGRESS_CAP_MS` sets how long, per attempt, a fetch may wait for its first data while the server's own progress numbers keep rising. The default is `600000`, or 10 minutes, and the setting requires Claude Code v2.1.295 or later.

```bash
export CLAUDE_RUNNER_FETCH_SERVER_PROGRESS_CAP_MS=1200000   # 20 minutes
```

Whole numbers other than `0` are clamped to the range `120000` to `1800000`, which is 2 to 30 minutes, so `3600000` behaves as `1800000`. A value of `0` or `off` removes the wait, and such a fetch is then cut off after two minutes without data.

## 3. Allow source that isn't a git repository

After a `checkout` hook runs, the runner checks that `.git` is present. If your hook materializes a non-git source, skip that check:

```bash
export CLAUDE_RUNNER_SKIP_GIT_VERIFY=1
```

The variable is unset by default, so the check stays active until you set it to `1`.